`env` in the Enterprise Admin Console's Claude Code settings holds variables that Code sessions in Claude Desktop began to follow in v20.24353.0 (2027-01-05), a change for third-party (3P) deployments. The variables concerned are those that turn features off or set timeouts and size limits. Over SSH and in WSL, few of them apply. Variables that were already saved started to apply with this update, so administrators were told to check them first.